**We're rolling back an upgrade of self-hosted Claude Managed Agents. Only newly created sessions can lose their workspace files, right?**

That depends on how you roll back:

- **Database restore:** The sessions at risk are those created since the backup.
- **Redeploy of 0.16.x or earlier:** Every session that ran after the upgrade is at risk, no matter when it was created.

So your assumption fits a restore, but in such a redeploy an older session that ran after the upgrade is exposed too. For each at-risk session whose `/workspace` files you want to keep, save them to a `.tar` file, one per session. In a restore, finish this before starting the sandboxes, because that step permanently deletes those files, even with idle cleanup off.